The head of claims at a mid-sized carrier has no appetite for overhauling everything at once. She would rather automate one task, see whether it pays off, and then decide. DXC Technology's Assure platform has a layer for that approach, called smart apps. Anthropic's case study on DXC defines them as purpose-built agents for single jobs. One example is first notice of loss, the step when an accident is reported. Another is reserving, which means setting money aside for a claim. Because each smart app covers a single job, the case study says, clients can start small, prove value and scale. Smart apps are one of the four layers of Assure, DXC's orchestration platform, and Claude runs inside all four.